Porting a snippet line by line from one language to another is not the recommended way to get Anthropic SDK syntax right. A team that has refusal-fallback code in Java and wants the PHP equivalent should not convert the Java by hand. It should fetch the runnable PHP programs that Anthropic publishes in `https://github.com/anthropics/anthropic-sdk-php`, under `examples/`. Each language's own repository plays that role, although the Rust repository includes no refusal-fallback examples.